Saved API keys and editable plans are two features of Claude Science, the beta set of scientific research tools in Claude, that depend on how a Team or Enterprise organization is configured. Both are included when **Chat and Cowork unified** is turned on, which is the recommended setup. Neither is included when the organization keeps that setting off and uses Claude Science in Cowork only, through the desktop app on Mac or Windows.